**Managed Agents on the Claude API, Claude Mythos 5.2, fast speed. Possible?**

That combination isn't offered. On the Claude API, Claude Mythos 5.2 and Claude Fable 5.2 get fast mode only through the Messages API. Fast mode is the faster inference configuration that delivers up to 2.5x higher output tokens per second at premium pricing.

Managed Agents on the Claude API supports fast mode for two models. It is available for Claude Opus 5.5, and it is in research preview for Claude Opus 5, which requires contacting your account manager for access.

So you have two routes. Build the agent on Claude Opus 5.5 and set `speed: "fast"` on the agent's model object, or keep Claude Mythos 5.2 and call the Messages API with `speed: "fast"` on each request.